To let a Claude Managed Agents agent call an MCP server as itself, using raw HTTP, add a workload authorization grant credential (beta, by request) to a vault with this JSON body:

```json
{"display_name": "Tickets", "auth": {"type": "wag", "mcp_server_url": "https://mcp.example.com/mcp", "scope": "tickets:read"}}
```

Four headers accompany it. The first uses a token from `ant` CLI sign-in and accepts another supported credential instead:

```
Authorization: Bearer $(ant auth print-credentials --access-token)
anthropic-version: 2026-10-21
anthropic-beta: managed-agents-2026-04-01
content-type: application/json
```

POST the request to the Claude API endpoint `https://api.anthropic.com/v1/vaults/{vault_id}/credentials`, substituting your vault's ID.